**Opting out of a project's plugin versus removing it from the project**

Suppose your repository's `.claude/settings.json` enables a Claude Code plugin that you don't want. Run `/plugin uninstall`, or pick **Uninstall** on the **Installed** tab of `/plugin`, and Claude Code asks how far the change should reach. To stop using the plugin yourself while the project keeps it installed, answer **Disable for me**, which records `false` for it in `.claude/settings.local.json`. To take its entry out of the shared `.claude/settings.json`, answer **Uninstall for everyone**.